Porting tool-calling code to the Claude API means dropping any message written under a `tool` or `function` role. Tool traffic is expressed as content blocks inside ordinary messages, whose arrays mix `text`, `image`, `tool_use` and `tool_result` blocks. Claude's request to run a tool is a `tool_use` block beside its generated content in an `assistant` message. Your answer is a `tool_result` block, which goes where client content goes, in a `user` message:

```json
{
  "role": "user",
  "content": [
    { "type": "tool_result", "tool_use_id": "toolu_01A09q90qw90lq917835lq9", "content": "15 degrees" }
  ]
}
```